**Q: Our MCP host is adding task support. Once a task is running, the user has already approved the tool call, so can we trust whatever input the task asks for a bit more than usual?**

No, because a task is not a higher-trust channel. In the Model Context Protocol Tasks extension (SEP-2663, created 2026-04-27), a task's `inputRequests` are its server-to-client requests. They carry elicitation payloads and sampling payloads from the server through the client to the user or the model.

Hosts MUST apply the same trust model to these payloads as to standard elicitation and sampling requests. Whatever treatment your host gives an ordinary elicitation or sampling request also applies when the request arrives inside a task.